**The state-preserver hook in Claude Code**

A state-preserver hook is a SessionStart hook with the `compact` matcher that prints a short summary of the files being worked on. Claude Code runs it right after compaction, the point at which a long conversation loses much of its detail, and feeds the printed summary back into context. With that summary in place, Claude picks up where it left off rather than starting cold. One simple command for this is `git status --short`, which lists uncommitted changes.